Claude Haiku 5.5 pairs a context window of 1M tokens with a max output of 128K tokens. Its pricing per MTok (million tokens) depends on prompt length. For prompts of 100K tokens or fewer, input costs $0.10 and output costs $0.50. Once the prompt is above 100K tokens, the rates are $0.50 for input and $2.50 for output. A prompt of exactly 100K tokens falls in the lower tier.